**True or False: Five Claims About Managed Agents Webhooks**

Each claim concerns the notifications that Claude Managed Agents POSTs to your HTTPS endpoint when a resource changes state.

**1. "The `session.status_idled` payload tells me whether the session hit its budget."** False. Payloads are intentionally thin, and `stop_reason` is not in the body. Fetching the session does not supply it either, as the session object has no such field. List the session's events and check the latest `session.status_idle` event for `budget_reached`. The body likewise omits `outcome_evaluations` and credential secrets.

**2. "Seeing the same `webhook-id` twice is normal."** True. One event can be delivered to an endpoint more than once. Every attempt has the same top-level `event.id`, equal to the `webhook-id` header, which makes it the key to dedupe on.

**3. "A handler bug that fails on one odd event will get my endpoint disabled."** False. The reason `auto-disabled after sustained delivery failures` applies to continuous failure for a sustained period. Duration is the trigger, a count of deliveries is not, and any single `2xx` restarts the window.

**4. "I can be notified when an agent's memory changes by subscribing to `memory_store.updated`."** False. That type deliberately does not exist. Memories and memory versions produce no webhooks, and per-memory tracking is done by polling the memory-versions endpoints.

**5. "Self-hosted work items are invisible to webhooks."** True. An environment emits events such as `environment.created` and `environment.archived`, but its self-hosted work items emit none.